Hannah's retail company reaches Claude through Claude Platform on AWS. She has AWS credentials in her shell and needs to remove one item from a Managed Agents session.

The beta Delete Session Resource endpoint has an AWS form with a regional host and a request that curl signs using `--aws-sigv4`:

```bash
curl https://aws-external-anthropic.$AWS_REGION.api.aws/v1/sessions/$SESSION_ID/resources/$RESOURCE_ID \
    -X DELETE \
    -H 'anthropic-version: 2026-10-21' \
    -H 'anthropic-beta: managed-agents-2026-04-01' \
    --aws-sigv4 "aws:amz:$AWS_REGION:aws-external-anthropic" \
    --user "$AWS_ACCESS_KEY_ID:$AWS_SECRET_ACCESS_KEY" \
    -H "x-amz-security-token: $AWS_SESSION_TOKEN" \
    -H "anthropic-workspace-id: $ANTHROPIC_AWS_WORKSPACE_ID"
```

The region appears twice, in the host and in the signing string. Her access key ID and secret go in `--user`, joined by a colon, while the session token travels in `x-amz-security-token`. The workspace is named by the `anthropic-workspace-id` header. No `Authorization: Bearer` header with an Anthropic API key appears in this version of the request.